Rocket Money's VP of Product & AI, Aaron Dignan, predicted that a "genuinely interesting game theory" is coming as AI agents from different companies start dealing with each other. Speaking with Anthropic about Rowan, the Rocket Money financial assistant built on Claude, he described an insurance company's bot answering the phone while Rocket Money's agent places the call, and asked what the most elegant way to solve that would be. He said he looks forward to seeing how Rocket Money applies pressure to the system and how the system reacts for the benefit of consumers.